**Clicks that land short after shrinking a screenshot**

If screenshots were reduced to 80% and clicks are dispatched unchanged, a click at (400, 240) misses the real position of (500, 300). Scaling Claude's coordinates by the inverse of the resize factor before dispatch fixes that. The shrinking is your application's job in the browser use tool (`browser_toolset_20260801`), for screenshots and zoom images alike, because the Claude API rejects oversized toolset images instead of downscaling them. The ceilings to respect are the model's image size limits and, beyond 20 images in a request, a stricter per-image limit.